The fhir-developer-skill, Anthropic's FHIR API guide in the anthropics/healthcare repository, separates several client errors. `400 Bad Request` is reserved for malformed JSON or a wrong `resourceType`. `422 Unprocessable Entity` covers missing required fields, invalid enum values (values outside a value set) and business rule violations. An If-Match ETag mismatch returns `412 Precondition Failed`, and the skill stresses that this case is not a 400. A request for a resource that doesn't exist returns `404 Not Found`.